Revocation through the Claude Admin API, such as removing an organization member or taking a user out of a workspace, changes nothing unless the request succeeds. After a failed request, the person keeps the access that the call was supposed to end. Any program that uses the Admin API to withdraw access should inspect the outcome of each removal, one request at a time, and treat a failed one as unfinished work.